Last month, Jonas set the design team's custom role in Claude Enterprise to start conversations at a high effort level. This week he opened the role and saw a lower level there, and nobody on his team had edited it. A fellow administrator had, however, tightened the company-wide limit for that model.

That change explains it. An effort cap is the highest effort level members can select for a model, and a custom role's default effort level can't be higher than the organization's effort cap for the default model. When the organization cap is lowered below the role's current default effort, the default effort is lowered to match. If Jonas wants the design team back at the earlier level, the organization's cap for that model has to allow it before he can select it again in the role's Models tab.